# Worked Example: A Shared Project Brief in Claude Docs

Priya leads an onboarding revamp. Her company is on a Team plan, and the admin has turned on Claude Docs, the paid-plan experience for living rich-text documents written together with Claude. She works on the web, since direct editing, comments and sharing changes happen on desktop or web.

She asks: "Draft a one-page project brief for the onboarding revamp as a doc I can share with the team." Claude writes the draft in front of her, asks a clarifying question and leaves comments explaining its choices.

Next she wants a chart in the page, and Claude pulls the data from one of her connected tools. The chart is a snapshot and will not update by itself, so before the next review she asks Claude to refresh it.

Her revisions use all three available methods. She fixes a typo by typing into the doc. On a weak paragraph she leaves a comment that @-mentions Claude, which makes the change and replies with what it altered and why. For a broader pass she asks in the conversation, and Claude shows every change. That last route is the conversational one, while direct edits and comments are specific to the design, deck and doc experiences.

Until now the doc has been private. Priya adds two colleagues by email, one to view and one to edit, which are the two levels docs offer. Designs and decks add a comment level. Both colleagues need a Claude account. A link for everyone in the organization was her other option. She and the editor then work in the doc at once, with changes saving as they go.